Two engineers at a logistics software firm maintain separate integrations. Tomás runs his on Claude Platform on AWS, and Mei runs hers on the Claude API. Both need to send a freight customer a link to the Verification Portal, and they assume that one shared function can cover both.

The kind of link depends on the platform, so they need two branches:

- On Claude Platform on AWS, Tomás creates an enrollment URL with `POST /v1/user_profiles/{user_profile_id}/enrollment_url`, which belongs to the beta User Profiles API. It produces a link that takes the user profile's end customer to the Verification Portal.
- On the Claude API, Mei creates an action URL instead.

An end customer here is the party that a user profile represents, such as the freight company. Their code should check which platform it is calling before choosing between the enrollment URL and the action URL.